Not every project has an SDK installed. A developer writing a shell script, or one who needs to see the exact HTTP requests, can still create environments, agents and sessions in Claude Managed Agents (beta). The route is raw HTTP against `https://api.anthropic.com`, for example with cURL:

```bash
curl -X POST https://api.anthropic.com/v1/environments \
  -H "Content-Type: application/json" \
  -H "x-api-key: $ANTHROPIC_API_KEY" \
  -H "anthropic-version: 2026-10-21" \
  -H "anthropic-beta: managed-agents-2026-04-01" \
  -d '{
    "name": "my-dev-env",
    "config": {
      "type": "cloud",
      "networking": { "type": "limited", "allow_package_managers": true, "allow_mcp_servers": true }
    }
  }'
```